After Claude has finished editing in VS Code, you can look over the files it edited during this session in a diff tab that is read-only. Some files may be absent from it, for example ones that were altered solely through shell commands. The Claude Code extension opens this tab when you run **Claude Code: Review Session Changes** from the VS Code Command Palette.